An analyst at a city planning office has a mixed pile of reading for the week: two academic papers, a long transport report with numbered pages, four shorter PDFs to go through together, and a scanned document from an old archive. He wants to know whether one tool for Claude can cover all of it.

The listing for PDF Token Saver in the Claude marketplace names exactly these kinds of material. It says the plugin is "For papers, long reports with page numbers, several PDFs at once, and attached scans." For the papers, the report and the four shorter files, he pastes the links and asks his question, and Claude reads the text. The scan is handled differently: the listing speaks of attached scans, so he attaches that one instead of linking it.